**From plain functions to a finished Claude answer**

A developer with working calendar functions wants Claude to call them as needed and wants only the last message back. The work left to the developer is small: express every tool as a function, hand the list to the SDK, and collect the final message after the loop has ended. The Claude SDK feature that accepts such a list is the tool runner, which the Python SDK exposes in its beta namespace as `client.beta.messages.tool_runner()`. Both tools below are functions decorated with `@beta_tool`.

```python
final_message = client.beta.messages.tool_runner(
    model="claude-opus-5-6",
    max_tokens=1024,
    tools=[create_calendar_event, list_calendar_events],
    messages=messages,
).until_done()
```